The manager of a chain of bakeries has three questions for her monthly slides: how revenue moved over the year, how five product lines compare, and which shops sell the most.

The chart selection guide in the data-visualization skill, part of the `data` plugin in Anthropic's knowledge-work-plugins repository, chooses a chart by the relationship being shown. Revenue across months is a trend over time, so a line chart is best; an area chart is the alternative if the values are cumulative or show composition. Product lines are a comparison across categories, which calls for a vertical bar chart, with horizontal bars when there are many categories or a lollipop chart as another option. Ordering the shops is a ranking, best drawn as a horizontal bar chart. A dot plot is an alternative there, as is a slope chart when two periods are compared.